# Worked Example: Reviewing a Portfolio and Its Approval Queue with EULER for Partner Managers

Suppose a partner manager has two questions: how the partner portfolio is doing overall, and which items still need a customer admin's approval. EULER for Partner Managers, a plugin in the Claude marketplace, has a skill for each. Both skills rely on EULER MCP tools, the tools of the EULER MCP that the plugin orchestrates.

**Step 1: See the whole portfolio.** The first question matches the `portfolio-pulse` skill. It generates a pulse, a one-screen view of the customer's entire partner portfolio. On that screen the manager finds four things:

- totals
- top performers
- who needs attention
- coverage gaps

**Step 2: See what awaits approval.** The second question belongs to `pending-approvals-triage`. This skill assembles a worklist of everything pending a customer admin's approval, which spans three categories:

- partner applications
- pending referrals
- pending deal registrations

The worklist is prioritized and age-sorted, so its order reflects how old each item is.

**What the manager receives.** The plugin's marketplace listing describes its output as self-contained HTML styled with the EULER design system. At the end of the two steps, the manager has a single-screen summary of all partners and an ordered list of applications, referrals and deal registrations that are still pending.